**Fastmail and MCP: a textbook introduction**

Fastmail appears in the Claude marketplace as an MCP server for Fastmail customers and accounts. Once Claude is connected to the server, it can act against a user's real Fastmail account.

The term MCP needs a definition first. In Fastmail's description, MCP is an open standard for how AI clients talk to external data and tools, and it is not tied to any one AI provider. In this arrangement Claude is the AI client, and the Fastmail account holds the external data that the client reaches through the server.

Fastmail explains where the server fits by relating it to interfaces that already exist. The company suggests thinking of it as "another API sitting alongside IMAP, CalDAV, and CardDAV." What sets it apart is the intended user. Those interfaces are designed for mail apps or calendar clients, while the MCP server is designed for AI models to use directly.

The server presents its capabilities as named tools, and the marketplace listing shows 24 of them. Most fall into four areas: email, calendars, contacts and notes. Examples from each area are `read_thread` for email, `rsvp_event` for calendars, `search_org_contacts` for contacts and `add_to_note` for notes.